The Claude Tag **Jira & Confluence** connector, which gives Claude access to an Atlassian Cloud site, can be tested with a one-line message:

```text
@Claude can you read PROJ-123 from Jira?
```

Here `PROJ-123` is an example Jira issue key, and the message asks Claude to fetch that one issue. Send it in a new thread, inside a channel where the connector is on. In your own test, use the key of an issue that the dedicated Atlassian account created for Claude can read.